**Q: After finishing the Amazon Bedrock wizard in Claude Code, I still have to add exports to my shell profile, correct? And where did my answers end up?**

No exports are needed. The wizard saves its result to the `env` block of your Claude Code user settings file, which spares you from exporting environment variables yourself.

That file is `~/.claude/settings.json`. The exception is when the `CLAUDE_CONFIG_DIR` environment variable is set, in which case the wizard writes to `$CLAUDE_CONFIG_DIR/settings.json` instead. Look in the `env` block there to see what was stored, and run `/setup-bedrock` to change your credentials, region, or model pins.